**Getting an organization's settings and provider into Claude Code**

Suppose a developer needs Claude Code to follow their company's settings and to work through the company's cloud provider or gateway. When the organization is managed in Anthropic's Enterprise Admin Console, signing in does both jobs. The command is `claude auth login`, and once it completes, the organization's settings take effect and its provider or gateway is the one in use. This kind of organization sign-in was added on November 20, 2026, in version 2.1.330.